**Quick one: can I pull up my last prompt in Claude Code the way I recall commands in a shell?**

Yes, with the arrow keys. In Claude Code, **↑** and **↓** scroll through your prompt history, meaning the prompts you have already entered. That is handy when the one you want is only a step or two back, for example a request to run the tests that you'd like to send again. For something buried deeper, Ctrl + R does a reverse search of the prompt history. Shortcuts vary slightly by terminal and IDE, and pressing `?` inside a session brings up the list that applies to your setup.